During code review, Hannah notices that her teammate's recipe-planning server has one catch-all branch for anything wrong with a client's follow-up. Garbled messages and a merely unanswered question about serving size end up with the same reply. She wants to know where to split it.

The server implements Multi Round-Trip Requests (MRTR) from the Model Context Protocol (MCP) specification version 2026-07-28, where a server requests more input and the client retries its original request with answers. MRTR separates two situations:

- A protocol error, meaning malformed JSON, an invalid schema or an internal server error, SHOULD get a JSON-RPC error response with a suitable code and message.
- Requested input that the client left out, and that the server needs, SHOULD get another `InputRequiredResult`, the response that asks the client for input.

The unanswered serving size belongs in the second branch.